A `securityContext` carries the pod security advice of the example Kubernetes Operations skill in plugin-dev's enterprise-devops sample plugin (anthropics/claude-plugins-official): run as a non-root user, use a read-only root filesystem and drop unnecessary capabilities.

```yaml
securityContext:
  runAsNonRoot: true
  runAsUser: 1000
  readOnlyRootFilesystem: true
  capabilities:
    drop:
      - ALL
```

The skill also restricts pod communication with a `networking.k8s.io/v1` NetworkPolicy. Its sample allows ingress to pods labeled `app: api` from pods labeled `app: frontend`:

```yaml
apiVersion: networking.k8s.io/v1
kind: NetworkPolicy
metadata:
  name: api-allow
spec:
  podSelector:
    matchLabels:
      app: api
  ingress:
    - from:
      - podSelector:
          matchLabels:
            app: frontend
```